An agent that grades students' chemistry worksheets should never look up answers online, so its developer explicitly switches off both browsing tools in the agent's configuration. The request fails with a 400 error, even though nothing was turned on.

The cause is specific to Claude Managed Agents on Amazon Bedrock (beta). The web search and web fetch tools are not available there. Naming either of them in the `configs` of the agent toolset, which is the agent's set of built-in tools, returns a 400 error even when the entry only turns the tool off. In C# and Go the field is `Configs`.

To fix the request, remove both entries from `configs`. If a later version of the grader does need search, Amazon Bedrock AgentCore Gateway gives agents their MCP tools, and these include AWS's Web Search Tool.